The `pauses` counter in Anthropic's sample manual tool loop for the Go SDK limits how often a `pause_turn` is resumed in a row. That stop reason signals that a server-side tool hit its iteration limit on the Claude Messages API. The sample increments the counter on each pause and fails when the turn is still paused after 5 resumes. Any other stop reason sets it back to 0.

```go
if resp.StopReason == anthropic.StopReasonPauseTurn {
    pauses++
    if pauses > 5 {
        log.Fatal("turn still paused after 5 resumes")
    }
    continue
}
pauses = 0
```